**Never stored a new connect token, since ours was already on the correct tunnel's page. Helm, Claude Enterprise MCP tunnel. Delete the Secret in `tunnel.connectTokenSecret` anyway?**

Leave it. In the cleanup after a domain or ID correction, deleting the old connect token Secret is conditional on having stored a new connect token. In that case you record the old name from `tunnel.connectTokenSecret` before creating the replacement Secret, and step 4 of the cleanup deletes the Secret with that recorded name. Nothing was replaced in your install, so step 4 has nothing to remove. Whichever case you're in, keep the `mcp-tunnel` Secret. For an install with another name, read that name in place of `mcp-tunnel`.